**Q: What's a better way to phrase "Do a complete valuation analysis of Netflix" for Claude?**

Ask for the plan before the valuation. The open-ended wording leaves too many decisions to Claude, and you may end up with an analysis that doesn't match your requirements or that uses inappropriate assumptions. Try this prompt:

"Create a plan for valuing Netflix (NFLX) using DCF methodology. List the data you'll need, calculations you'll perform, and assumptions you'll make. Let me review before you proceed."

It specifies the ticker and the method, DCF (discounted cash flow), and it has Claude lay out data, calculations and assumptions. The last sentence holds execution until you have looked things over, so you see the planned methodology before the work begins.